The plugin install path is off limits for writes under the conventions of Anthropic's Claude for Healthcare plugin. The file `plugins/healthcare/CLAUDE.md` states the rule and its reason in one line: "Never write under the plugin install path (versioned cache, wiped on upgrade)." Skills and bundled MCP servers put their local data in `~/.claude/data/healthcare/<component-name>/` instead.